`-32603 Call handle error` is a Zoom MCP error that appears in the quick fixes of the zoom-mcp runbook, part of the partner-built Zoom plugin for Claude. The runbook says it likely comes from missing required parameters or from a server-side call handling failure. The recommended response is to re-check the required arguments against the live schema and then retry.